# Decision guide: container or crop tool for vision work with Claude Fable 5.1

Two setups give Claude Fable 5.1 a closer view of dense visual material. They differ in how much infrastructure you operate and in how much of the available benefit you get.

| | Agent with a container | Crop tool only |
|---|---|---|
| What you provide | A container holding the raw images or videos, plus basic image-processing libraries such as PIL and OpenCV | One tool that returns a chosen region of the image, cropped and enlarged |
| Benefit | The full benefit for vision work | Also helps |
| When it fits | You can run a container | A container is too much overhead |

**Choose the container when you can support one.** Running Claude Fable 5.1 as an agent with access to the original files and to image libraries is the route to the full benefit. A team that already runs its agent alongside a container can place the images or videos there and add PIL and OpenCV.

**Choose the crop tool when the container is the obstacle.** A cropping tool is useful by itself. The model picks an area, and the tool sends back that area cut out and enlarged, which lets the model study specific details in more depth. This also scales test-time compute, the computation spent while answering a request, with image tokens, the tokens that represent images in the model's input.

**Where to start on the lighter path.** The crop tool recipe in the Claude cookbook, at https://platform.claude.com/cookbook/multimodal-crop-tool, includes a working definition of such a tool.